**Old variants scored without the new metric**

A metric introduced at round 4 of an eval hill-climb leaves earlier variants with no value for it, and comparing them with later ones would be uneven. No variant of the Claude-powered app should be recommended from that mixed record. The `/claude-api hillclimb` workflow closes the gap by scoring the earlier variants again with the grader that now includes the metric, which makes the comparison apples-to-apples. This is called re-grading in place.